**Making parallel extractions line up**

A consultant sends each quarterly report to a separate model call and gets back four summaries in four different shapes, which makes comparing quarters slow.

He can model his instructions on the sample prompt in the Claude Cookbook recipe "Using Haiku as a sub-agent". There, Claude Opus 5.5 generated one prompt for all the Claude Haiku 5.5 sub-agents, each of which reads a single quarter's Apple earnings PDF. The sample first supplies context: "Your output will be combined with other agents' extractions from the other quarters of Apple's fiscal year 2023." It then splits the extraction into headed sections, including:

1. Document identification
2. Total net sales for the quarter
3. Net sales by category
4. Net sales by reportable segment
5. Key contributors to changes in net sales

Its output format asks each sub-agent to use clear headings that match these sections.